**Our workloads authenticate through cloud IAM. Does that change how we should set up credentials for an MCP tunnel?**

Yes, it points you to programmatic access. MCP tunnels on Claude Platform (research preview) offer two ways to authenticate setup, and the deciding question is whether you have an OIDC identity provider. Cloud IAM is one example, as are a Kubernetes cluster and SPIFFE. With one available, use programmatic access through Workload Identity Federation, where your stack mints short-lived API tokens from that provider. Manual credentials, meaning a tunnel token from the Claude Console plus a server certificate signed by a CA you register there, suit organizations with no such provider and anyone who is testing.